During code review at a bicycle-repair booking startup, someone spots an asterisk in the settings that let the company's Cloud Functions call the Claude API. The engineer who added it explains that it was a shortcut to admit all of the company's own functions at once, and assumes outsiders cannot match it.

Outsiders can match it. The setting belongs to a federation rule in Workload Identity Federation (WIF), which tells Anthropic which Google-signed identity tokens may be exchanged for a Claude API access token. A `subject_prefix` with a trailing `*` matches arbitrary service accounts across every Google Cloud project, not only the startup's, and any of them could obtain a federated Anthropic token. Google's `sub` claim is an opaque numeric ID without a stable prefix.

The fix removes `subject_prefix` from the rule's `match` block, sets the full numeric ID in `claims.sub`, and adds `claims.email` and `audience`.